The seo-ai-visibility skill's content rewrite guide, part of Anthropic's small-business plugin, covers the meta description, the short summary text attached to a web page. It should run under about 155 characters, read like a person wrote it, and contain a reason to click. The guide contrasts generic claims with concrete ones:

```
Bad:   Okonkwo Mechanical provides HVAC solutions to residential and
       commercial customers with quality service and competitive pricing.
Good:  HVAC repair, installation, and maintenance across Bergen County.
       Tune-ups from USD 89. Emergency service 7 days. Family-owned since 2009.
```